Latency from unwanted reasoning is something a prompt can address, particularly when the system prompt has grown large or complex and Claude has begun thinking too frequently. The prompt points out that thinking slows replies, reserves it for cases where answer quality meaningfully improves (usually multistep problems), and makes a direct response the choice in doubtful cases. Depending on the model, lowering effort may be the better option, and on Claude Fable 5.2 it replaces the prompt. The technique is an instruction on when to think, used to guide Claude's adaptive thinking.